Wrapper scripts are a customization option in Claude Code self-hosted environments, and they are a way to supply per-session credentials. A session is one Claude Code task that a developer started, which in a self-hosted environment executes on a host inside the organization's network. Wrapper scripts sit alongside lifecycle hooks, on-demand runners, MCP servers, and permissions as ways to customize sessions. Self-hosted environments are in public beta on Team and Enterprise plans and are off by default.